Meeting Intelligence is Notion's skill for meeting prep. It defines which pages to search, how to structure outputs and what sections to include. The skill works with a Notion connection, a Model Context Protocol (MCP) server that searches, reads and creates pages. Anthropic presented the pairing in its December 19, 2025 article "Extending Claude's capabilities with skills and MCP servers" as an example in which the MCP server provides Claude's access to the tool and the skill defines what to do with it.